**Add certificate**, on a tunnel's detail page in the Claude Console, is where the developer's own CA certificate is registered for Claude Platform MCP tunnels (research preview). In the quickstart that file is `data/ca.crt`, and it can be uploaded or its contents pasted. The tunnel's proxy terminates inner TLS with a server certificate that this CA signed. After the upload, the **Needs certificate** badge beside the tunnel's name disappears.